In a failed tool call for an escape room's puzzle-reset agent, the error text reads `[agent token removed]`, and the developer concludes that the token can never leak. That is only partly right.

A self-hosted Claude Managed Agents server signs a short-lived agent token for MCP calls. Whether the MCP entry uses `auth` or `agent_token_header`, the server doesn't give that token to the model or to the worker that runs the agent's shell and file tools. When an MCP server repeats the token in an answer, the Managed Agents server swaps in the placeholder.

Only a simple echo is caught, such as the one in this error message. An MCP server can still write the token into a tool result in pieces or in another encoding. The model reads that result, and so can anyone able to read the session's events, including the worker.